# Timeline of a risky release, following the Kubernetes Operations example skill

This sequence applies the advice of Kubernetes Operations, an example skill in the sample enterprise-devops plugin from Anthropic's plugin-dev plugin, to a hypothetical high-risk change.

**Before release.** Resource requests (guaranteed resources) and limits (maximum allowed resources) are set, as the skill says always to do for production workloads. Its sample requests `256Mi` of memory and `250m` of CPU, with limits of `512Mi` and `500m`. An `autoscaling/v2` HorizontalPodAutoscaler names the Deployment in `scaleTargetRef`, with `minReplicas: 2`, `maxReplicas: 10` and a CPU `averageUtilization` of 70.

**Choosing the strategy.** A high-risk change that wants gradual validation points to canary. A critical service needing instant rollback would point to blue-green instead: deploy green, test it, switch traffic to it and keep blue for quick rollback.

**Canary begins.** The new version receives 10% of traffic while metrics and errors are monitored.

**Restarts appear.** For frequent restarts, the skill checks `kubectl get pods` and `kubectl logs <name>` for liveness probe failures or OOMKilled, and fixes them by adjusting health checks or increasing memory. Logs from a crashed container come from `kubectl logs <name> --previous`, while `kubectl exec -it <name> -- /bin/sh` and `kubectl exec <name> -- env` run commands in the pod.

**Memory is examined.** Running `kubectl top pods` shows whether pods are near their memory limit, and `kubectl top nodes` shows node usage. The remedies are higher limits or an optimized application.

**Tuning.** The skill's approach begins with low limits, tracks actual consumption and increases gradually based on metrics. Requests match typical usage, and limits sit at 2x requests for headroom.

**Decision.** Traffic increases gradually, and the rollout is completed or rolled back.